Client-side downsampling means shrinking an image in the application before it goes to the Claude API. It matters on Claude 4.7 and later models, whose high-resolution tier can use up to roughly three times more visual tokens (28×28-pixel patches) for an image than a standard-tier model does. Downsample unless the task needs the added fidelity, as computer use, screenshot understanding and dense documents may. Resizing ahead of upload has two further benefits: it minimizes latency and it simplifies coordinate-based workflows.